**500K instead of 1M: Sonnet 5.5 and Haiku 5.5 in Claude Desktop**

A 500K window, half of the former 1M, is what Claude Code 2.1.352 set for auto-compact on Sonnet 5.5 and Haiku 5.5. The smaller window applies in the Claude tab of Claude Desktop when it runs on third-party providers. The value is adjustable by admins, and the setting they use for it is `autoCompactWindow`.